Spend limits, plugins, project tags, Claude Tag and Claude Academy enrollments are Claude Admin API endpoint groups reserved for Claude Enterprise (claude.ai) organizations. None of the five is available to a Claude Console (Claude Platform) organization. Two conditions apply on the Enterprise side. Project tags and Claude Tag are in beta, and Claude Academy enrollments are unavailable to any organization that has HIPAA readiness enabled.